**What `gcloud auth application-default print-access-token` outputs**

`gcloud auth application-default print-access-token` writes out an access token from Application Default Credentials (ADC), and it needs a machine where the gcloud CLI is installed. Raw HTTP calls to Claude Models on Google Cloud (Anthropic managed) send that token in the `Authorization: Bearer` header.

```bash
gcloud auth application-default print-access-token
```

The output is short-lived. Run the command again whenever a call needs a token, and don't keep an earlier result around.